**The discovery document for signing in with Claude lists ES256 and RS256, so my JWT validator should allow both, right?**

No. Configure it to accept the one algorithm your app is set to. The OpenID discovery document at `https://identity.anthropic.com/users/.well-known/openid-configuration` names both under `id_token_signing_alg_values_supported`, but each app uses a single one.

In signing in with Claude, currently a beta, ES256 is the default for ID tokens, the signed JWTs that identify the person. You get RS256 only by switching the app to it in the Claude Console. If you never changed that setting, allow ES256 and reject RS256; if you did switch, do the reverse. The exception to the one-algorithm rule is the period while a switch is underway.